# Before and after: adding live text to an existing session loop

An application on Claude Managed Agents (beta) with the Python SDK may already handle `agent.message`, the buffered event emitted once a model request completes. Users see nothing until then. Event deltas supply a best-effort preview, and the converted loop looks like this:

```python
previews: dict[str, BetaManagedAgentsAgentMessageEvent] = {}

with client.beta.sessions.events.stream(
    session.id, event_deltas=["agent.message"]
) as stream:
    client.beta.sessions.events.send(
        session.id,
        events=[
            {
                "type": "user.message",
                "content": [{"type": "text", "text": "Explain the build script."}],
            },
        ],
    )
    for event in stream:
        match event.type:
            case "event_start":
                snapshot = accumulate_managed_agents_event(None, event)
                if snapshot is not None:
                    previews[event.event.id] = snapshot
            case "event_delta":
                preview = accumulate_managed_agents_event(
                    previews.get(event.event_id), event
                )
                if preview is not None:
                    previews[event.event_id] = preview
                    print("".join(block.text for block in preview.content))
            case "agent.message":
                preview = accumulate_managed_agents_event(
                    previews.pop(event.id, None), event
                )
                print("".join(block.text for block in preview.content))
            case "span.model_request_end":
                previews.clear()
            case "session.status_idle":
                break
```

| Concern | Before | After |
| --- | --- | --- |
| Opt-in | None | `event_deltas=["agent.message"]` on this connection |
| Partial text | Unavailable | Each delta extends the stored snapshot, which is written back when not `None` |
| Final text | Printed on arrival | Replaces the preview and pops its entry |
| Interrupted turn | No preview state | `span.model_request_end` empties the map |

The stream opens first and the user message is sent inside the context manager, so the connection is listening before generation starts.

One step is left to the interface: before `previews.clear()`, close whatever it is still drawing for each remaining entry. Those previews never received a buffered event, will get no more deltas, and are not final text.

The exit event here is `session.status_idle`. A loop reading one session thread's stream breaks on `session.thread_status_idle`, which reports that the thread completed its turn and went idle.